A publishing specialist at a research firm receives a draft in which one page holds a lone graph and the next holds only a table. She asks how full the pages of numbers are meant to be.

The initiation report template in Anthropic's initiating-coverage skill (equity-research plugin, anthropics/financial-services repository) states a layout principle for Financial Analysis & Performance, pages 21-24. These pages should be "VERY DENSE", with 5-7 charts interspersed with financial tables. Each page should carry multiple elements: a table plus 1-2 charts.

This matches the template's report-wide formatting guidance, which calls for maximum density and forbids a single chart on its own page. She can fix the draft by placing the lone graph beside its related table, then checking that the total across pages 21-24 falls between five and seven charts.